# Decision Guide: Choosing a Web Tool Version and `allowed_callers` in the Claude API

The Claude API offers web search and web fetch in basic versions (`web_search_20250305`, `web_fetch_20250910`) and in `_20260209` and later versions. The newer ones add dynamic filtering, which filters search results through internal code execution. The `allowed_callers` field on a tool says who may call it: Claude directly (`"direct"`), a code execution container (such as `"code_execution_20260120"`), or both.

| Version | Default `allowed_callers` | Zero Data Retention (ZDR) |
|---|---|---|
| `web_search_20250305`, `web_fetch_20250910` | `["direct"]` | Eligible |
| `_20260209` | Code execution caller only | Not eligible by default |

Versions later than `_20260209` that use dynamic filtering are likewise not ZDR-eligible by default.

**Is dynamic filtering wanted?** Pick a `_20260209` version and leave its default caller in place. This choice gives up ZDR eligibility, because the filtering depends on code execution.

**Must the tool be ZDR-eligible?** There are two routes. The basic versions qualify as they are. A `_20260209` or later version can be used after setting `"allowed_callers": ["direct"]`, which disables dynamic filtering by skipping the code execution step.

**Does the chosen model support programmatic tool calling?** If it does not, a `_20260209` web tool requires `allowed_callers: ["direct"]`. Leaving it out returns a validation error that tells the developer to set it.

The second and third questions can lead to the same definition:

```json
{
  "type": "web_search_20260209",
  "name": "web_search",
  "allowed_callers": ["direct"]
}
```